On the train home, Wanjiru Walker is following a Claude Code session through the Claude app. She started it on her laptop that morning so she could steer it from her phone, and now she wants to try a second approach from the same starting point without giving up the first.

Version 2.1.273 of Claude Code made this possible by adding forking from the Claude app. It applies to a session started in one of two ways, either from the command line or from inside a running session:

```bash
claude --remote-control
```

```
/remote-control
```

From the Claude app, Wanjiru forks that session, and the fork runs as a background session on her own computer, which in her case is the laptop where the original began.